`foundry.NewClient(cfg)` constructs an Anthropic Go SDK client for Claude on Microsoft Foundry from a `foundry.ClientConfig` value. On the config, set `Resource` together with `APIKey`, or with `AzureADTokenProvider` for Microsoft Entra ID. As an alternative, set the `ANTHROPIC_FOUNDRY_API_KEY` and `ANTHROPIC_FOUNDRY_RESOURCE` environment variables.

```go
import "github.com/anthropics/anthropic-sdk-go/v2/foundry"
```